Reviewing the Claude API setup for a warehouse-inventory assistant on Azure App Service, a developer spots a mismatch that worries her. The configuration contains `"token_lifetime_seconds": 600`, yet the managed identity tokens from Microsoft Entra ID can run up to 24 hours. She starts drafting a timer to fetch new credentials by hand.

Two different tokens are involved in Workload Identity Federation. The workload presents an Entra token and gets back an Anthropic access token. The `token_lifetime_seconds` field, which sits on the federation rule that matches the Entra token's claims, governs only the Anthropic access token. It does not describe the Entra token; the accepted Entra lifetime is `max_jwt_lifetime_seconds` on the issuer.

Her timer is unnecessary when she uses an Anthropic SDK, because the SDK refreshes the access token for her.